A procurement lead has narrowed a purchase to a few named suppliers. She wants to identify each one in a spending dataset, read up on it individually, and then set them side by side.

Ramp Rate, the portion of Ramp Data that covers vendor adoption, pricing, and switching trends, has three tools in the Ramp Data MCP that center on particular vendors:

```
ramp_rate_resolve_vendor
ramp_rate_get_vendor_profile
ramp_rate_compare_vendors
```

Going by the names, `ramp_rate_resolve_vendor` concerns resolving a vendor, `ramp_rate_get_vendor_profile` concerns a vendor's profile, and `ramp_rate_compare_vendors` concerns comparing vendors, which matches the three things she set out to do. Claude users get these tools through the Ramp Data plugin in the Claude marketplace, whose listing describes the underlying data as real corporate spend across 50,000+ businesses.